# Design note: one skill-download helper for three cloud platforms

The helper downloads a skill version's content as a zip archive through Download Skill Version Content, a beta endpoint of the Claude API. It has to run on Claude Platform on AWS, Google Cloud (Anthropic managed) and Microsoft Foundry. The path ending `/v1/skills/$SKILL_ID/versions/$VERSION/content` and the header `anthropic-version: 2026-10-21` are common to all three requests, so they go in shared code. The URL prefix and the credentials go in one branch per platform.

**Microsoft Foundry branch.** Its inputs are a resource name, which forms part of the host, and a key for the `api-key` header.

```bash
curl https://$ANTHROPIC_FOUNDRY_RESOURCE.services.ai.azure.com/anthropic/v1/skills/$SKILL_ID/versions/$VERSION/content \
    -H 'anthropic-version: 2026-10-21' \
    -H "api-key: $ANTHROPIC_FOUNDRY_API_KEY"
```

**Google Cloud (Anthropic managed) branch.** It needs a project and a workspace ID for the URL. The Bearer token is the output of `gcloud auth application-default print-access-token`.

```bash
curl https://claude.googleapis.com/v1/projects/$ANTHROPIC_GOOGLE_CLOUD_PROJECT/locations/global/workspaces/$ANTHROPIC_GOOGLE_CLOUD_WORKSPACE_ID/invoke/v1/skills/$SKILL_ID/versions/$VERSION/content \
    -H 'anthropic-version: 2026-10-21' \
    -H "Authorization: Bearer $(gcloud auth application-default print-access-token)"
```

**Claude Platform on AWS branch.** This one takes a region, an access key ID, a secret access key, a session token and a workspace ID, and it signs the request with SigV4.

```bash
curl https://aws-external-anthropic.$AWS_REGION.api.aws/v1/skills/$SKILL_ID/versions/$VERSION/content \
    -H 'anthropic-version: 2026-10-21' \
    --aws-sigv4 "aws:amz:$AWS_REGION:aws-external-anthropic" \
    --user "$AWS_ACCESS_KEY_ID:$AWS_SECRET_ACCESS_KEY" \
    -H "x-amz-security-token: $AWS_SESSION_TOKEN" \
    -H "anthropic-workspace-id: $ANTHROPIC_AWS_WORKSPACE_ID"
```

The workspace ID is handled inside the branches because the AWS request carries it as a header and the Google Cloud request carries it as a path segment.